# Questions and answers: from Claude in Slack to Claude Tag

**We want Claude in our Slack workspace. What should we use?**
Use Claude Tag. On August 3, 2026, Claude in Slack switched over to the new Claude Tag experience, which is the way to integrate Claude and Slack.

**We were on the earlier Claude in Slack. Is there a path forward?**
Yes. Organizations that used the earlier integration can migrate to Claude Tag.

**Which plans include it?**
Team and Enterprise. Claude Tag is in beta, and it works in Slack today.

**What does it do when we tag it?**
Tag @Claude into a conversation and it takes on real work, drawing on your organization's tools and the shared context surrounding the request. Claude operates under its own identity rather than a teammate's.

**Does it retain anything about our channels?**
It does. Claude builds up context by remembering relevant information from the channels it's in.

**Must someone watch the thread until the task is done?**
Claude can follow up and check in on its own. It can post when a job finishes, and it can tag you when a thread stalls.

**Is the cost per person?**
No. Claude Tag is consumption-based, which means spend is determined by usage rather than by how many people there are.

**Who controls that spend, and where?**
A Primary Owner or Owner manages it from the usage settings in the admin console. Usage analytics on the same page break the spend down by channel.